One scope adds a confirmation to the creation of an Enterprise Admin API key. The usual route for a Claude Enterprise organization runs through claude.ai: open **Organization settings**, choose **API** (https://claude.ai/admin-settings/api-access), locate **Keys**, click **Create key**, supply a name and scopes, then click **Create**. The extra button, **Confirm and create key**, has to be clicked as well when the key includes `delete:compliance_user_data`.